`delete` targets whatever sits at its `path`, file or directory, in the Claude API memory tool, a client-side tool whose operations run in your application. Given a directory, the handler removes it recursively along with all its contents. One path is off limits: the `/memories` root. Claude's tool description says it cannot delete that directory, so reject any `delete` that points there.

```json
{
  "command": "delete",
  "path": "/memories/old_file.txt"
}
```